**Can someone give me a complete curl command for listing memory versions on Amazon Bedrock?**

This command calls List Memory Versions, a beta endpoint of the Claude API on Amazon Bedrock:

```bash
curl https://bedrock.$AWS_REGION.amazonaws.com/anthropic/v1/memory_stores/$MEMORY_STORE_ID/memory_versions \
    -H 'anthropic-version: 2026-10-21' \
    -H 'anthropic-beta: managed-agents-2026-04-01' \
    --aws-sigv4 "aws:amz:$AWS_REGION:bedrock" \
    --user "$AWS_ACCESS_KEY_ID:$AWS_SECRET_ACCESS_KEY" \
    -H "x-amz-security-token: $AWS_SESSION_TOKEN"
```

Set five shell variables first: `AWS_REGION`, `MEMORY_STORE_ID` (the `memstore_...` ID of the store), `AWS_ACCESS_KEY_ID`, `AWS_SECRET_ACCESS_KEY` and `AWS_SESSION_TOKEN`. The request is a GET signed with AWS Signature Version 4. Because it sends no query parameters, it uses the defaults: up to 20 versions per page and the `basic` view, in which each version's `content` is `null`.